Three months without pay is what a newly started medical practice faces if joining an insurer's network and getting credentialed takes three months. From that point follows the view that quicker contracting with providers helps small practices remain independent. The argument belongs to Curative CEO Fred Turner, whose health insurance company signs provider contracts with Gwen, an agent that runs mostly on Claude Opus.